**First time wiring a Cloud Functions service to Claude with Workload Identity Federation. That service account ID is a really long number. Is part of it enough for the rule, or do I paste all of it?**

Paste all of it. The Anthropic federation rule, which controls which Google identity tokens can be exchanged for Claude API access, should match `sub` exactly. Put the Google service account's complete numeric unique ID in `claims.sub`, inside the rule's `match` block:

```json
"claims": {
  "sub": "104892101234567890123"
}
```

Never use `subject_prefix` for Google tokens. The ID has no stable prefix, and a prefix ending in `*` matches arbitrary service accounts in every Google Cloud project. To get the value, run `gcloud iam service-accounts describe` on the account with `--format='value(uniqueId)'`. Pin `claims.email` next to it as well.